Require SSO on a split domain (one domain with several identity providers) blocks anyone who is offered no provider on the Claude sign-in page, because they can't sign in with email or Google either. If they should have access, add them to the identity provider's SCIM directory or set it back to "Everyone at its domains". Don't hide every provider on such a domain unless everyone signs in from the identity provider's app dashboard. Split domains are in beta for parent organizations enrolled in centralized management, on Enterprise plans and Claude Platform.